Team plugins for Claude Cowork can be shared through the organization's marketplace. A plugin can bundle skills, which people build for their recurring processes so that Claude knows their vocabulary, their steps, and the outputs they expect. Skills should be validated with evals before anyone relies on them.